# Questions about publishing a Claude plugin

**Where do people find plugins and connectors inside Claude?**

They browse Anthropic's directory, at claude.ai/directory. It is Anthropic's catalog of plugins and connectors, and it is the place a developer submits to for a public listing.

**Do I need to become a partner before I submit?**

No partner program stands in the way. Anyone on a paid Claude plan can submit, which means Pro, Max, Ultra, Team, or Enterprise. On Team and Enterprise, your role in the organization also has to allow it.

**Does a submission appear as soon as I send it?**

Anthropic checks each submission before it is listed, so submitting a plugin or connector and having it listed are separate events.

**I found Claude Marketplace. How do I submit there?**

Claude Marketplace, at claude.com/marketplace, is a website where people browse four kinds of things: plugins, connectors, partner products, and service partners. It has no submission process of its own. Developers submit to the directory instead.

**Can I share a plugin without listing it publicly?**

Two routes avoid a public directory listing. The first is your own marketplace for Claude Code. The second is rolling the plugin out to your whole organization. A team that built a plugin only for its coworkers can take either route and skip the directory, while a developer who wants the plugin in the catalog that people browse inside Claude submits it to the directory.